**Having a Claude API account is enough to use Claude Mythos 5.1, right? I figured every listed model was open to every customer.**

Claude Mythos 5.1 is an exception. Anthropic makes it available only to organizations that have been verified through one of its verification programs, and its status reads "Active (verification required)." The Cyber Verification Program is one such program, though it is an example rather than the only route.

To request access, your organization applies to the verification program that covers its use case. Verification attaches to the organization, so the application is the step to take before planning any work around the model ID `claude-mythos-5-1`. The Cyber Verification Program is described at https://support.claude.com/articles/14604842.